**Q: How much did retrieval really improve the Claude Cookbook's insurance ticket classifier? Any numbers?**

Accuracy rose from about 70% to 94%. The guide "Classification with Claude" measured this with Claude Haiku 5.5 on a test set of 68 insurance support tickets in 10 categories. The starting point was a simple prompt with category definitions only. The improved version used retrieval-augmented generation (RAG), which adds similar labeled training tickets to the prompt as examples.

Most categories reached perfect or near-perfect accuracy with RAG. Claims Assistance, Claims Disputes and Account Management, among others, scored 1.00 in precision and recall. Errors remained, though: Billing Inquiries had a recall of 0.67 and General Inquiries 0.71. Some edge cases stayed ambiguous even with relevant examples, and the guide addresses them next with chain-of-thought reasoning.